When an owner using Anthropic's small-business plugin asks to close the month or the books, the request is routed to the /close-month command. The command has an order: the reconciliation skill runs at the start, and the forecast refresh and the distribution of the close packet come after it. The skill in that opening position, the first link of /close-month, is called month-end-prep.